**Can I ask for page=2 when listing agent versions?**

*I'm used to APIs where pages are numbered. I assumed `page=2` would give me the second batch of versions from the Claude API's `GET /v1/agents/{agent_id}/versions`.*

Despite its name, `page` is not a page number. List Agent Versions, a beta Managed Agents endpoint of the Claude API, paginates with opaque cursors, meaning strings that you pass back as received without interpreting them.

The optional `page` query parameter is a string that takes such a cursor. You get it from the previous response, whose `next_page` field holds the cursor for the following page. Make the first request without `page`, then repeat with `page` set to each `next_page` value. When `next_page` is null, there are no more results.